**Secret Service on Linux: restoring a keychain for the MCP Inspector**

A running Secret Service, for example `gnome-keyring`, together with libsecret gives the MCP Inspector an OS keychain to use in place of its plaintext secrets file, the fallback it writes when no keychain is reachable. Install libsecret and start the service, or alternatively launch the Inspector from inside a desktop session. At its next start the Inspector transfers the secrets from the file into the keychain and then deletes the file.